**`scheduledTasksEnabled`**

`scheduledTasksEnabled` is a Claude Desktop setting for third-party (3P) deployments that was introduced in v2.110.0 on 2026-09-15. Setting it to `false` turns off scheduled tasks in both Cowork and Code. Three effects follow: the Scheduled page is hidden, existing tasks stop running, and Claude can no longer schedule new work.